**The MCP tunnel detail page in the Claude Console**

MCP tunnels, in research preview on Claude Platform, route traffic to MCP servers that run in your private network. Each tunnel has a detail page in the Claude Console with two parts: a **Connection** section and a **Certificates** section.

The **Connection** section holds two fields. **Domain** is the name that Anthropic assigned to the tunnel, in the form `abcd1234.tunnel.anthropic.com`. The proxy, which is part of the tunnel stack you run inside your network, defines routes as subdomains of that name. A route called `wiki` is therefore reached at `wiki.abcd1234.tunnel.anthropic.com`.

**Token** is the tunnel token, the secret with which your stack dials in. Click the eye icon, labeled **Show token**, to fetch it, and then use the copy icon to move it into the secret store that your tunnel stack reads. The same field offers **Rotate token**, which invalidates the current value and issues a replacement. Connections that cloudflared has already established stay up through a rotation. Each reveal and each rotation is written to your organization's Compliance API activity log.

The **Certificates** section lists the CA certificates registered on the tunnel. Anthropic checks the inner TLS connection to your proxy against these certificates. Until at least one is active, the tunnel cannot accept connections, and the picker for adding MCP servers to an agent leaves it out.

Someone with the developer role can view the page but cannot change it. Rotating the token and managing certificates take the admin role in the organization.